**`linked_organization_spend_limit_reached` compared with `linked_organization_billing_unavailable`**

`linked_organization_spend_limit_reached` and `linked_organization_billing_unavailable` are the two `402` codes in Claude Platform OAuth linked billing (beta), where your app's Claude API requests are billed to a customer's organization. For missing credit, timing separates them. The first goes to an organization that has billing set up and no credit when the request arrives. The second usually appears when credit runs out after Claude has started a reply, though a suspension can cut a reply too. Neither goes to an organization without billing set up: it gets `403 user_profile_not_billable`.